A live-captioning product managed by Gabriel requests fast inference on every call. After adding a substitute model for declined requests, he needs to predict which speed that second attempt will use.

In the beta Claude Messages API, each entry in `fallbacks`, the server-side retry list for policy declines, has an optional `speed` of `"standard"` or `"fast"`. With the `server-side-fallback-2026-07-01` beta header, an entry that leaves `speed` out runs at `fast` only when two things hold: the request sets `speed` to `fast`, and the organization can use fast mode on the fallback model. Otherwise, or when the entry's `speed` is `null`, the attempt runs at `standard` speed.

Should Gabriel want fast mode for the main model alone, he states it in the entry:

```json
{
  "speed": "fast",
  "fallbacks": [
    {"model": "SUBSTITUTE_MODEL", "speed": "standard"}
  ]
}
```